A product manager at an online conference company is drafting a feature list for a Mac client. She wants webinars, small-group rooms and automatic meeting summaries, and needs to know which broad areas Zoom's Mac toolkit exposes before she briefs her engineers.

According to the macOS Reference Map in the partner-built Zoom plugin for Claude, the Zoom Meeting SDK for macOS has four notable API surface areas, meaning groups of programming interfaces:

1. ZoomSDK service/controller interfaces
2. Meeting, audio, video, share, webinar and breakout modules
3. AI companion, smart summary and avatar related interfaces
4. Raw data helper/delegate interfaces

Her webinar and small-group items match the webinar and breakout modules in the second area, and her summaries match the smart summary interfaces in the third. The map lists these areas by name only, so her engineers would check details in Zoom's API reference.